Someone chatting with Claude Opus 4.8 in one of the Claude apps may wonder which instructions the model was given for that setting. Those instructions form its system prompt, and Anthropic makes the text available to read, covering both the apps and claude.ai. The place to look is the release notes area of the Claude Platform documentation, in the system prompts overview, where the anchor for this model is https://platform.claude.com/docs/en/release-notes/system-prompts/overview#claude-opus-4-8.